`client.Beta.MemoryStores.New(ctx, ...)` is the Go SDK method that creates a memory store for Claude Managed Agents. A memory store, in public beta, is a workspace-scoped collection of small text documents that persists across sessions. The TypeScript SDK's counterpart is `client.beta.memoryStores.create({...})`. Go capitalizes the names, uses the verb `New` and takes `ctx` first, while TypeScript uses camelCase and passes an object to `create`.

```go
client.Beta.MemoryStores.New(ctx, ...)
```

```typescript
client.beta.memoryStores.create({...})
```